Now and then, a museum's speech-archive assistant returns a quotation that is slightly paraphrased. The developer knows that a second model call to grade each reply would multiply costs, and asks whether any verification outside the agent is left.

For a Claude Managed Agents (beta) agent that answers one question at a time, a check in the developer's own code that calls no model is fine. Confirming that each cited quote appears word for word in the source text is the standard example, and plain Python handles it:

```python
missing = [q for q in cited_quotes if q not in speech_text]
```

When `missing` is not empty, sending the failed answer back to the same session is also acceptable, a few times at most. What stays off the table is a model-based second pass: another session, another model call, or a roster of checker agents grading the same answer.